**The memory sync interval in `EnvironmentWorker`**

The sync interval limits how often `EnvironmentWorker`, the Python, TypeScript or Go SDK worker for self-hosted Claude Managed Agents environments, reconciles a session's memory stores. Reconciliation happens after tool calls and at most once per interval, which defaults to 15 seconds. Each pass works in two directions: changes made to the store remotely are written to disk in the sandbox, and files that the agent changed locally are uploaded.